**I passed my workspace ID to `workspaces.rateLimits.list` in the Anthropic TypeScript SDK, so I pass it first to `update` as well, don't I?**

No, the two beta methods take different first arguments. `list` starts with the workspace ID, but `update` starts with the ID of the rate limit that you want to change.

```ts
// GET /v1/organizations/workspaces/{workspace_id}/rate_limits
client.beta.organization.workspaces.rateLimits.list(workspaceID, { ...params });

// POST /v1/organizations/workspaces/{workspace_id}/rate_limits/{rate_limit_id}
client.beta.organization.workspaces.rateLimits.update(rateLimitID, { ...params });
```

The mix-up is easy to make because the update endpoint's path contains both IDs, with the workspace ID coming first. On your Anthropic SDK `client`, the method signature still leads with `rateLimitID`. Listing a workspace's rate limits returns `BetaWorkspaceRateLimitsPageCursor`, and updating one returns `BetaWorkspaceRateLimit`.